A QA tester has a long saved conversation and a report that one block was removed from the prompt. She has been searching the transcript by eye to guess which one.

Guessing is unnecessary with the beta Messages API (`POST /v1/messages`). Its `input_transformations` response array, enabled by the header `anthropic-beta: thinking-binding-controls-2026-08-01`, lists blocks that were removed or that failed a binding check and stayed. Every entry has a `path` in the form `messages.{i}.content.{j}`. Here `i` indexes the `messages` array that was sent, and `j` indexes that message's `content` array.

```json
{"type": "thinking_dropped", "path": "messages.5.content.0", "reason": "model_binding_mismatch"}
```

This entry points to index 0 of the `content` array in the message at index 5. The tester should look it up in the exact request that was sent. Error messages use the same form, so one lookup routine serves both.